A reporter who has just moved to a local news desk in Queens needs to get oriented quickly. One week the story is a building on her block, the next it is a neighborhood school, and after that a nonprofit that holds a city contract. She already works in Claude and wants the city's records available there.

Akil — New York City, a listing in the Claude plugin marketplace, brings New York City public records into Claude. It covers properties and permits, public schools, city contracts and spending, organizations, and neighborhood context, which matches the range of her assignments. The listing says the records come with source references, context, and coverage limits, so she has something to check before she prints a claim. To start, she opens the Akil listing on claude.com and selects "Add to Claude."